Priya and Daniel share a study table. Priya wants each case reduced to one line for her outline, while Daniel wants every part of a case laid out. They wonder whether one study tool can suit both habits.

The `/case-brief` skill in the law-student plugin, part of Anthropic's claude-for-legal GitHub repository, handles this by reading each student's stored preferences. It tells Claude to load this file and match the brief format recorded there:

```
~/.claude/plugins/config/claude-for-legal/law-student/CLAUDE.md
```

The reason is that students differ. Some want a one-line brief, meaning the rule plus the citation, and others want full treatment. If Priya's file records one-liners, the skill directs Claude to work at that depth, and Daniel's file can call for the fuller version. At either depth the skill defaults to scaffolding: it supplies a template and questions, and the student writes the brief.